**`exclude_deleted_users` returns a 400 on `/analytics/cost`. It worked on `user_cost_report`.**

Add `group_by[]=actor`. In the beta Usage and Cost Analytics API, `exclude_deleted_users` is valid only when results are grouped by actor (the identity behind each request), and a request lacking that grouping fails with a 400 error. This differs from how you used it on the legacy Claude Enterprise per-user reports.

Its effect is narrow. A row is removed only when its `actor` is a user marked `deleted: true`. Rows belonging to non-user identities are kept, and so are rows with `actor: null`, which hold unattributed usage. If you want nothing but users in the output, also pass `actor_types[]=user_actor`.